Someone who wants an AI agent to read contracts and pull out their deadlines can find a plugin for that job in the Claude marketplace. The entry is named Revalidata Contracts and carries the subtitle "Revalidata – Contract Deadline Reader". It sits at claude.com/marketplace/plugins/prism-mcp, where an "Add to Claude" link is shown. The stated purpose is to equip an agent with a contract reader, and the listing cautions that dates can be missed.